Bundle credentials and allow entries should not overlap in Claude Tag. An allow entry is a Bundle's domain entry with the action `{"type": "allow"}`; avoid creating one for requests that a credential already matches. When both match, the request usually still receives the credential, including one held at a wider precedence level such as the organization. In some Slack channels, those with channel-only access among them, it can leave without the credential. The Claude Tag API, which creates allow entries, is in beta and available only to Claude Enterprise organizations.